Finding the folder that contains the running script works differently in an ES module. A TypeScript file that reads local input for the Claude API cannot rely on `__dirname` or `__filename` there, as both are undefined. The working approach converts the module's URL to a file path and takes its directory, as shown below. Code that still calls `path.join(__dirname, ...)` in an ESM `.ts` file fails when run, with `ReferenceError: __dirname is not defined`.

```typescript
// script directory in ESM
const here = path.dirname(fileURLToPath(import.meta.url));
```